**My script exits before the answer comes**

*Here's a strange one. I created a Claude Managed Agents session with a first message, then right away ran a second script that opens the event stream, sends a follow-up, and breaks on `session.status_idle`. It quit without printing the reply to my follow-up.*

The first turn was probably still in progress. Your loop stops when a turn ends, so the end of that earlier turn can stop it before the answer to your new message shows up.

Hold the follow-up until the session is idle. On a self-hosted server, you can check the status in the browser console under **Sessions**, or by running `ant beta:sessions connect` with the session's ID.